**Q: I'd rather not poll on a timer. Can an MCP server just send my client events the moment they happen, and how would I tell several feeds apart?**

Yes, for event types that advertise push delivery. The MCP Events extension (SEP-3415, Final, created 2026-10-05) uses a long-lived `events/stream` request, one per subscription, and the server delivers events as they occur. It is a standard JSON-RPC request whose `id` enables cancellation with `notifications/cancelled`. The `id` is also echoed in `_meta` on every `notifications/events/*` message, letting a client demultiplex concurrent streams on stdio. For a request with `id` 1, messages include:

```json
"_meta": {"io.modelcontextprotocol/subscriptionId": 1}
```

The current MCP specification is authoritative for later changes.